**We pulled a notice from Anthropic through the compliance review API, and honestly nobody on the team knows how we're meant to answer it. Where do the instructions live?**

For three of the four notice kinds, look in the notice's `message` field, which holds its text. In the Claude API's beta Compliance API, a notice whose `kind.type` is `question` means Anthropic is asking your organization something, and its `message` explains how to reply.

For the kinds `warning` and `action_taken`, a reply isn't always needed. If such a notice does need an answer, its `message` explains how to give one. The fourth kind, `response_requested`, asks you to respond to the cases listed in the notice's `case_ids`. All four are listed by `GET /v1/compliance/review/notices`.